A band-name generator has a "wildness" slider that users drag from tame to absurd. Behind it, the app turns the slider position into a `temperature` value and also fills in `top_p` and `top_k` on each Claude Messages API request. After the team moved to the newest API version, every click returned an error, and trying a different Claude model changed nothing.

Claude API version `2026-10-21` removed the `temperature`, `top_p` and `top_k` request parameters. They are rejected, and a request that sends any one of them returns a 400 error on every model. Dropping two and keeping the third still fails.

With `anthropic-version: 2026-10-21`, all three must be absent from the request body. In Python, with the body held in a dictionary:

```python
for name in ("temperature", "top_p", "top_k"):
    request_body.pop(name, None)
```

The slider needs to be unhooked from those parameters as well.